**A row without a cost code in the results**

Five cost codes had spend this month, yet six rows come back, one of them with no code. That sixth row represents usage with no tag value. It can include cost from members who tagged every chat and session, since certain cost carries no value regardless. This is the expected layout of a Usage and Cost Analytics API response grouped by `tags.claude_apps[cost_code]`, available in beta to eligible Claude Enterprise organizations.